The effort limit on turning off thinking applies to several Claude models on the Messages API. Those models accept the `thinking.type` value that removes up-front reasoning only when effort is `high` or lower. Claude Opus 5, Claude Haiku 5.5 and Claude Sonnet 5.5 carry this ceiling. A second restriction comes with it: on the limited models, effort can't change partway through a conversation. With thinking off, effort still applies to the text and tool calls.